Filling in a web form, following links and reading the resulting page are steps that never leave the webpage. For that kind of job, Claude doesn't need the full desktop environment that the computer use tool operates through screenshots, mouse and keyboard. A tool whose members read the page and act on it directly matches the work more closely, and on Claude Platform that is the browser use tool.